**Telling Claude Code which ID is a Fable model**

On a third-party provider, Claude Code's automatic model fallback treats one configured model ID as a Fable model. That ID comes from the same setting that decides what the `fable` alias runs, so an administrator handles both with a single value. The setting is the environment variable `ANTHROPIC_DEFAULT_FABLE_MODEL`, and it takes the full model name or the provider's equivalent identifier.